Kofi is the IT administrator at a furniture manufacturer on a Claude Enterprise plan. Colleagues have asked to use Claude inside their Google files, and he wants to know whether the plan's administrative controls reach that far.

Anthropic's October 6, 2026 announcement says that they do. On Enterprise plans, controls such as the Compliance API, customer-managed encryption keys (CMEK), and OpenTelemetry audit export apply to the Claude for Google Workspace add-on too. The add-on, which puts Claude in a sidebar in Google Docs, Sheets, and Slides, was in public beta on all paid plans, but Anthropic stated this coverage for Enterprise plans specifically. Kofi's company is on that plan, so the statement applies to it. He can deploy the add-on to the domain or to selected groups from the Google Admin console.